A developer uploads a reporting Skill as a zip file in claude.ai and then expects to reference it from the Claude API, but it is not there. The Skill has to be uploaded again, this time through the Skills API (`/v1/skills` endpoints). The reverse also holds, since API uploads are not available on claude.ai, and Claude Code keeps filesystem-based Skills that are separate from both. Custom Agent Skills do not sync across surfaces, so every surface needs its own upload and its own management.